**Confirming that Claude's pull request reviews are working**

A GitHub check run called "Claude Code Review," showing up within a few minutes of opening a test pull request, is the expected sign for repositories whose reviews trigger automatically. Repositories set to Manual wait for a person, so their first review begins once someone posts `@claude review` as a comment on the test pull request. Both checks confirm the setup of Code Review for Claude Code, offered on Team and Enterprise plans where zero data retention is off.